**Could batch jobs continue a Claude thread overnight?**

*We're on Claude Platform on AWS and hoped to put `thread` into Message Batches items. Would another platform allow it?*

Switching platforms won't help. The Messages API is the only API listed as supporting message threads, the beta feature that keeps a conversation on the server so you send only new messages. That holds on all four supported platforms: the Claude API, Claude Platform on AWS, Claude Models on Google Cloud (Anthropic managed) and Microsoft Foundry.

A Message Batches request item that includes `thread` ends with an `invalid_request_error` in the batch results. Token counting rejects it too, with a 400 error, so count the full conversation with `system` and `tools` instead. Send threaded turns to `/v1/messages` with the beta header value `message-threads-2026-08-12`.